"Unit storyline context" is a 2–3 sentence section in science plans from Anthropic's `k12-lesson-plan-creation` skill. If the teacher has said where the lesson sits in a unit, it places the lesson there, covering what students figured out last time and how today advances the explanation. Otherwise the lesson is written to stand alone and is connected by concept, naming the ideas it builds on and pairs with. The skill's reason is that schools sequence topics their own way, so a placement guessed from the standards' canonical order fits only schools that follow it.